**Azure infrastructure, but not the customer's tenant**

An administrator connecting Claude Desktop on third-party (3P) to Microsoft Foundry might assume that the model runs within the company's own Azure tenant. Neither hosting option works that way. If inference takes place on Azure infrastructure, in a service that Anthropic operates, the deployment is Hosted on Azure. If prompts and completions travel to infrastructure belonging to Anthropic, the deployment is Hosted on Anthropic. The 3P mode is the one in which Claude Desktop uses an inference provider chosen by the organization.